A marketing coordinator tries to attach a restricted PDF in Claude for Word and gets "Restricted by your organization's access policy and not uploaded." Her admin, reviewing the case, wonders whether a screenshot of the same page would trigger that message too.

It would not be checked. The message comes from sensitivity label blocking, which on Enterprise plans keeps Claude for Excel, PowerPoint, Word, and Outlook from reading content with Microsoft Purview labels the organization blocks. In Word, Excel, and PowerPoint, labels are checked in the open document and in attached PDFs and current Office formats. Images, text files, archives, attached emails, and cloud links have no label check of their own in any of the add-ins. The admin should rely on the organization's own access controls for those types, and the coordinator should attach a different file.